**Q: I do most of my work in the terminal and would like to handle Knock workflows and templates from the command line. Does the Knock plugin for Claude have anything for that?**

It does. The skill you want is knock-cli, one of seven skills in the Knock plugin on the Claude plugin marketplace. It gives guidelines for working with the Knock CLI, Knock's command-line interface, to manage the notification resources in a Knock project. Workflows and templates are the two resource types its description names, and it covers other notification resources in the project as well.